A tool call needs your application's confirmation or result, its event has just arrived, and the agent is busy producing events about other work. Your client has to answer the call at that point. It also can't count on a result directly following its call, since other events may come between the two. These conditions apply when async tools (beta) are enabled in a Claude Managed Agents session, and they are why an existing client might have to be updated.